**Two ways a Claude API call fails, and the Python classes for each**

A request can go wrong before any answer arrives, or the answer itself can be an error. The Anthropic Python SDK reports both situations by raising a subclass of `anthropic.APIError`, and two of those subclasses carry extra detail about what happened.

`APIConnectionError` covers the first situation, in which the SDK can't reach the API. A request that times out raises `APITimeoutError`, a subclass of `APIConnectionError`. The place to look for detail is `__cause__`, which holds the underlying exception.

`APIStatusError` covers the second situation, in which the API returns an error response (4xx or 5xx). Its `status_code` attribute gives the status, and its `response` attribute gives the raw `httpx2.Response`, headers included.

```python
import anthropic

client = anthropic.Anthropic()

try:
    message = client.messages.create(
        max_tokens=1024,
        messages=[{"role": "user", "content": "Hello, Claude"}],
        model="claude-opus-5-6",
    )
    print(message._request_id)
except anthropic.APITimeoutError as error:
    print("Timed out:", error.__cause__)
except anthropic.APIConnectionError as error:
    print("Unreachable:", error.__cause__)
except anthropic.APIStatusError as error:
    print("Error response:", error.status_code, error.response)
```

The timeout clause is placed first because Python would otherwise match the parent class, `APIConnectionError`, and never reach it.

On the success path, the example prints a request ID, which identifies the call when it is reported to Anthropic. The SDK copies it from the `request-id` response header into the `_request_id` property on the object that most methods return, including `client.messages.create()`. An example value is `req_018EeWyXxfu5pfWkrYcMdjWG`.